"No drop" works as a filter on results, not on experiments. Under this quality limit, `/claude-api latency-optimize` tests every change that fits the Claude application. The limit comes into play afterward, when the project's eval scores are in: changes scoring at least as well as today, allowing for normal run-to-run noise, are kept, and the others are not.